**How does the React example in the Zoom plugin's Video SDK for Web screen-share guide wire up incoming shares without leaving listeners behind?**

Its `ScreenShare` component registers two listeners inside `useEffect` and removes both with `client.off` in the effect's cleanup function:

```typescript
client.on('active-share-change', handleShareChange);
client.on('passively-stop-share', handlePassiveStop);

return () => {
  client.off('active-share-change', handleShareChange);
  client.off('passively-stop-share', handlePassiveStop);
};
```

`handleShareChange` handles someone starting or stopping a share. When the payload's `state` is `'Active'`, it stores the sharer's ID, calls `stream.attachShareView(payload.userId)` and appends the returned element to a container `div` held in a ref, `containerRef`. For any other state, it calls `stream.detachShareView` with the stored `activeShareUserId`, if there is one, resets that ID to null and empties the container. The second handler, `handlePassiveStop`, runs when the local user is forced to stop sharing.